**When does the near-limit notice appear?**

*I tell our gateway users that Claude Desktop warns them at 75% and 95% of any limit. Someone says they got no warning at 80% of their 5-hour limit. Bug?*

Your numbers describe versions before Claude Desktop 20.3155.0, where the notice above the message box appears from 75%, and again from 95%, of any limit. In 20.3155.0 or later, the thresholds differ by limit:

- 5-hour limit: from 90%
- Weekly limit: from 75%
- Spend limit: from 75%, and again from 95%

On a newer version, 80% of the 5-hour limit is below the threshold, so no notice is expected. When a user on an LLM gateway has passed these shares on several limits, the notice covers the limit they're closest to.